Twelve characters is the maximum length advised for the short label attached to a question in an interactive Claude Code slash command, and the stated reason is clean display. That label is the `header` parameter of AskUserQuestion, the tool that prompts a user with choices:

```typescript
header: "Auth method",  // Short label (max 12 chars)
```

The limit appears as the "Concise header" best practice in `interactive-commands.md`, a reference file of the command-development skill in the plugin-dev plugin, published in the anthropics/claude-plugins-official repository.